Denying a tool call in the Claude API Go SDK's beta tool runner has two effects: the action is skipped, and Claude is told about the denial. Both come from returning an error at the approval check, before the handler reaches its work, for example `fmt.Errorf("denied by the user: %s", input.To)`. `BetaToolRunner` passes that error back to Claude as a `tool_result` marked `is_error: true`.